More than 200,000 tokens of history is the threshold to check when returning self-hosted Claude Managed Agents from 0.20.0 to 0.16.x or earlier. Past that size, certain sessions end for good the next time they take a turn on the older release, so work still wanted from them has to be completed before 0.20.0 stops. The sessions affected by this limit are those that run Claude Haiku 4.5.